**Keeping an off-domain redirect URI without proving its domain**

Some redirect URIs on a Linked billing app may sit outside the homepage's domain with no DNS proof at all, since the Claude Console doesn't check them. The exemption stops at domain proof: on a live app, an edit to such a URI still triggers review (organizations with invoiced billing have no reviews). The URIs in question are the local ones, on `localhost`, `127.0.0.1` or `[::1]`. Linked billing is part of the Claude Platform OAuth beta.